**`mcp_tool_listing` comes first, one per fetched server**

`mcp_tool_listing` blocks open the Claude Messages API response after an MCP connector server is added mid-conversation (beta), with one block for each server whose tool list the API fetched. That makes `content[0]` an unreliable place to look for the reply. Inspect every block's `type`: listing blocks expose `mcp_server_name` and `tools`, and `text` blocks expose `text`. In the Python SDK:

```python
for block in response.content:
    if block.type == "mcp_tool_listing":
        print(block.mcp_server_name, [tool.name for tool in block.tools])
    elif block.type == "text":
        print(block.text)
```